**The gateway can't change: rewrite the request or set the header?**

Your SDK language decides the answer when a gateway in front of the Claude API has to go on receiving `X-Api-Key` under API version `2026-10-21`. In three Anthropic SDKs you take the key out of `Authorization` on outgoing requests and return it to the old header: Python does it with an `auth` function on the HTTP client, while PHP and Ruby use a middleware. In the other four you write the header by hand, through `defaultHeaders` in TypeScript, `ExtraHeaders` in C#, `option.WithHeader` in Go, and `putHeader` in Java.